An auto repair shop owner has a scribbled list of fifteen things he wants from a new service advisor. Some are duties, some are requirements, and some are wishes, and he is unsure how to sort them.

Three fields in the role intake of the job-post-builder skill, part of Anthropic's Small Business plugin, give him the categories. The intake is the Phase 1 step that gathers details before research or writing.

Key responsibilities are three to five things the hire will own day to day. Must-have qualifications are hard requirements: years of experience, specific skills and credentials. Nice-to-have qualifications are preferred but not required.

He would narrow the duties to three to five, put anything a candidate cannot lack under must-have, and move the wishes to nice-to-have. Where one of these fields is missing, the skill tells Claude to ask him instead of guessing.